A developer on a car-dealership CRM has sent her first C# request asking Claude to extract lead details in a fixed JSON shape. The call succeeds, and she now holds a `response` object with a list of content blocks and no obvious place where the data lives.

Her request used structured outputs with a raw JSON schema, meaning the schema went as plain JSON in `OutputConfig` and the Claude API shaped its answer to match. The JSON arrives in the response's text content block. With the Claude C# SDK, she selects each block's `Value`, filters to `TextBlock`, takes the first one, and deserializes its `Text`:

```csharp
// response is the result of await client.Messages.Create(...)
if (response.Content.Select(block => block.Value).OfType<TextBlock>().FirstOrDefault() is { } textBlock)
{
    var contact = JsonSerializer.Deserialize<JsonElement>(textBlock.Text);
    Console.WriteLine(contact);
}
```

The `is { } textBlock` pattern skips parsing when no text block is found. `JsonSerializer` and `JsonElement` come from `System.Text.Json`.